**Can I run `claude plugin eval init` in a CI job?**

*I hoped to generate an eval suite for my Claude Code plugin as a pipeline step. Will `claude plugin eval init` work there like it does on my machine?*

Not in its normal form. `claude plugin eval init` asks you about your plugin, then proposes cases and graders, tries them, and writes the files. It needs a terminal to ask those questions.

In CI, use the `--bare` form with a name of your choosing:

```bash
claude plugin eval init --bare <name>
```

That command gives you the blank template instead of the guided result. If you want the proposed cases and graders, run plain `claude plugin eval init` from a terminal.